`scope_id` is the parameter of `client.beta.files.list` that selects the files associated with one Claude Managed Agents session. In TypeScript you set it to the session's ID and send it together with `betas: ["managed-agents-2026-04-01"]`. The file entries come back in the result's `data` array, which an ordinary `for...of` loop can walk.

```typescript
const files = await client.beta.files.list({
  scope_id: session.id,
  betas: ["managed-agents-2026-04-01"],
});
for (const f of files.data) {
  console.log(f.id, f.filename);
}
```